**Q: We mostly want to grow inside customers we already have. My understanding is that prospecting in the Common Room plugin for Claude handles that too, not just new logos. Correct?**

Correct. According to its listing in the Claude marketplace, the Common Room plugin's Prospecting feature serves two goals: finding net-new companies and surfacing warm contacts in existing accounts. The second goal is the one that fits your situation. The feature builds prospect lists by industry, size, location, or signal activity. That last criterion relates to the signal data the listing describes for the plugin as a whole, which comes from product usage, engagement, and intent signals.